**Do `zoom` and `cursor_position` both want an image back?**

*Both look like "inspect the screen" actions in Claude's computer use toolset, so I was going to route them to one handler.*

Give them separate handlers, because their inputs and results differ under `computer_toolset_20260801`.

`cursor_position` arrives with an empty `input`, `{}`. Reply with a brief text result stating the pointer's location in screenshot pixels, for example `X=512, Y=384`.

`zoom` arrives with an area to examine:

```json
{ "region": [100, 200, 400, 350] }
```

The four numbers are the top-left and bottom-right corners. Capture that part of the display at full resolution and return it as an image. Both the region and the reported position use the pixel space of your full-display screenshots, with the origin at the top left.